**400 error after adding the new memory beta to `betas`. Why?**

*Beta headers usually stack, I thought, so I appended `agent-memory-2026-07-22` next to `managed-agents-2026-04-01` on my memory store calls.*

These two can't be combined there. On Claude Managed Agents memory store endpoints, `agent-memory-2026-07-22` is a replacement for `managed-agents-2026-04-01`, and a request carrying both gets a `400` error. If your SDK code passes `betas` explicitly on memory store calls, remove `managed-agents-2026-04-01` from those calls and put the new value in its place. As an HTTP header, the request then carries:

```
anthropic-beta: agent-memory-2026-07-22
```

This replacement rule concerns memory store endpoints.